**My script treats "no results" from the Activity Feed as "Compliance API disabled." We're on Claude Platform on AWS. Is that logic sound?**

It's wrong, because those two states produce different responses. When `GET /v1/compliance/activities` returns a list, the Compliance API is on, and that holds even when the list is empty. Events may still be on their way, since one can take up to 2 business days to appear.

When the Compliance API is off, the request fails with a 400 error and this message:

```text
Compliance API is not enabled for this organization
```

Have the script branch on that error. To fix it, turn on the **Compliance API** toggle in the Claude Console, wait about 1 minute, and send the request again.